Underwriting by AIG Assist is an underwriting tool that the insurer AIG created in collaboration with Anthropic. The work began with the Claude 2.0 model. AIG's intent was for the tool to process and analyze data from every submission received in the lines of business where it is deployed. Anthropic's case study on AIG describes the collaboration as building workflows in a highly regulated industry.